**Questions a team asks before moving a strict-tool agent to another cloud**

*Our agent sets `strict: true` on its tools so that Claude's tool inputs match our JSON Schema. Does that feature exist outside the Claude API?*

Yes. Strict tool use is a stable feature offered through the Messages API on seven platforms: the Claude API, Amazon Bedrock, Amazon Bedrock (bedrock-runtime), Claude Platform on AWS, Claude Models on Google Cloud (Anthropic managed), Claude Models on Google Cloud (Google managed), and Microsoft Foundry.

*If we change models during the move, could we lose it?*

Every model supports strict tool use through the Messages API, so the choice of model does not decide whether the feature is available. The applicable endpoint is `/v1/messages`.

*Is the feature eligible for zero data retention?*

It is eligible on a qualified basis. Prompts and Claude's outputs are not stored, while the JSON schema alone is cached, for up to 24 hours since last use. Restrictions apply to Covered Models. Availability on every model and zero data retention eligibility are therefore separate matters, and a team that switches models should check whether those restrictions touch the new one.

*What about HIPAA?*

Strict tool use is HIPAA eligible, provided that protected health information (PHI) is kept out of tool schema definitions. Since that condition concerns what is written in each tool's `input_schema`, it is checked by reading the tool definitions themselves.